How are pyvar's compute workers put together? The Numba Monte Carlo kernel, SciPy GARCH fitting and Celery task dispatch are among the parts covered by architecture notes meant for contributors to the pyvar codebase (github.com/fibtecltd/pyvar). Those notes make up the skill pyvar-arch-compute, which comes with the Pyvar Arch Compute plugin in the Claude marketplace.